Overnight, a tourism board's agent compiles destination dossiers, and the batch no longer finishes by morning. One engineer wants the fastest setting available; another fears thinner dossiers.

Both are describing a tradeoff that Anthropic measured with a single Claude Opus 5.5 agent on DRACO, a deep-research benchmark scored from 0 to 100. Dropping effort from the default `medium` to `low` cut the typical task's time by 84% and scored 13.3 points lower. The alternative stays at `medium`, ends the task with a sentence saying that time matters, and adds a clock such as `[elapsed 252s]` before every request. That version scored 9.2 points above `low`.

Lower effort saved more time and cost than the sentence and clock did, and it gave up more score. The board can choose `low` for the tightest deadline, or the clock at `medium` to keep more quality.